**Four beliefs about cutting Claude costs, checked against measurements**

**"The model upgrade does the work."** One measured Claude migration says otherwise for dated prompts. With a heavily dated, extended prompt, the upgrade by itself left accuracy almost unchanged, and auditing the prompt recovered more than ten times the gap. With only lightly planted cruft, the gap was about 2×. The more dated the prompt, the larger the multiple.

**"A weaker model is the way to save money."** The least expensive configuration is frequently a stronger model run at lower effort. A stronger model tends to use fewer tokens per task, which can give it both the better score and the smaller bill. This is a measured direction with no fixed magnitude. It was observed at list prices, on ordinary-sized tasks, and it varies by benchmark, so test it on your app's eval before relying on it.

**"Higher effort always scores higher."** Quality along the effort axis is only weakly monotone. Single-run screens in one measured model family put high effort below low effort, a tie within the measured noise band of roughly ±6, while high effort consumed 1.7× the tokens. For this reason the staircase walk, the recommended search over a grid of model tiers and effort notches, never relies on effort raising quality.

**"The staircase walk is mainly a way to spend less on evals."** The walk moves monotonically from the grid's top-left corner along the acceptable-quality boundary, covering about (tiers + effort notches) cells in place of (tiers × effort notches) and skipping the expensive corner. On cheap evals, though, its value is pre-registrable discipline more than savings. One measured program's complete grid came to about $20 all-in.